Since a school district rolled out stricter rules on what Windows PCs may run, its web developer can no longer sign in to the staging server from Claude Desktop. The card reads "This computer won't start Claude's SSH sign-in helper".

Windows has blocked a helper program that shows the OpenSSH client's prompts, so sign-ins requiring a password, one-time code, or key passphrase fail. The district's administrator fixes it by allowing the helper programs in application control and then asking the developer to try again.

Newer versions have a fallback. On Windows with Claude Desktop 4.16336.0 or later, and with the `sshTransport` setting either unset or set to `auto`, the app's built-in SSH client makes the connection instead if the app itself can't start the helper.